The `claim-chart` skill in the litigation-legal plugin of Anthropic's claude-for-legal repository describes the baseline for fraud as 9 elements, often condensed to 5, and lists three state variations for civil element charts. Delaware uses 5 elements per *Stephenson v. Capano Dev.*, 462 A.2d 1069 (Del. 1983). California follows the CACI 1900 pattern instruction, with 5 elements and reliance that is "justifiable." New York requires pleading with particularity under CPLR 3016(b), and there scienter is a distinct element.